**My memory store has been edited loads of times, but the Claude API only gave me some of the versions. How do I read the response and get the rest?**

List Memory Versions (beta) is paginated. A 200 response is a JSON object with two keys. `data` is an array holding one page of `memory_version` objects, and `next_page` is a cursor string, for example `"page_MjAyNS0wNS0xNFQwMDowMDowMFo="`.

Take the `next_page` value and send it back as the `page` query parameter on your next request to `/v1/memory_stores/{memory_store_id}/memory_versions`. Leave `page` out for the first call. Keep going until `next_page` comes back as `null`, which means no results remain. Pages hold 20 versions by default; `limit` accepts 1 to 100, but `view=full` caps a page at 20.